An office manager keeps a simple spreadsheet of the add-ons her team uses with Claude, with one column recording the tools each add-on lists. A colleague has asked for the food delivery one, and she needs to fill in that column accurately.

The answer is on the Uber Eats page in the Claude marketplace, at claude.com/marketplace/plugins/uber-eats. Under the heading "Tools", the plugin lists exactly two names:

```
search
publish_analytics
```

She copies both as written, in lowercase, with an underscore in `publish_analytics`. The page gives the two tools by name only, without a separate description of either. For the plugin as a whole, the listing says users can search and browse nearby restaurants and dishes, so she records that as the general purpose of Uber Eats alongside `search` and `publish_analytics`.